Connectors link apps and services to Claude Cowork so that Claude can retrieve data and take actions within them. Many connectors are not usable until each user links their own account, so an administrator's approval alone may not be enough. Administrators should announce when new connectors are approved and live. If a connector requires individual OAuth setup, they should also share directions for how users authenticate.